Two prompts for a recipe-scaling app sit side by side in the Claude Console. A developer saved one in late 2024 and created the other in March 2025, never touching the settings of either. One shows temperature 0 and the other shows 1, and he wonders whether a teammate edited them.

Nobody had to. On February 24, 2025, the Console's default temperature for new prompts changed from 0 to 1. The reason was consistency with the Claude API, whose default temperature the Console now matched. Existing saved prompts were unchanged, so the 2024 prompt kept its 0 while the March prompt started at 1.

To compare the two prompts fairly, he sets the same `temperature` on both. The value 1 corresponds to the API default that the Console was aligned with.